**`write:claude_tag` is sufficient by itself**

In the beta Claude Tag API, available only to Claude Enterprise organizations, `write:claude_tag` needs no companion scope to add a plugin to a Claude Tag Bundle. A Bundle gives Claude tools in the Slack channels and workspaces that it's attached to. The related scopes on an Enterprise Admin API key do other jobs: `read:claude_tag` reads a Bundle's plugins, and `read:plugins` finds the organization's plugin IDs. Because neither one is required for the addition itself, keep the number of people who hold a `write:claude_tag` key small.